An online retailer accepts purchases that shopping agents place for customers. Its risk analyst, Hana, doesn't want her automated reviewer studying spending patterns on a payment that the customer never authorized, or whose authorization was already used.

The Claude Cookbook's fraud review agent on Claude Managed Agents handles this with a custom tool named `verify_mandates`. It relies on AP2 (Agent Payments Protocol), where signed mandates prove that a user authorized a payment. Given a `transaction_id`, the tool validates the Checkout and Payment Mandate JWTs for signature, constraints and double-spend. The ordering and the reject rule are written into the tool's description in Python:

```python
"description": "Validate the AP2 Checkout and Payment Mandate JWTs (signature, constraints, "
"double-spend). Run this FIRST. If valid=false, constraints_satisfied=false, or "
"double_spend_detected=true, reject immediately.",
```

Any one of those three outcomes calls for an immediate reject, ahead of any behavioral analysis.